A pricing analyst asked for new limits on how the assistant may change prices, and her colleague plans to set them in a custom configuration. He asks whether the server will adjust that configuration to match what the backend already uses. It will not. In the merchant-mcp-server of Anthropic's anthropics/commerce-agents repository, a `MerchantAgentConfig` passed to `build_server` is used as given. This matters because guardrails run twice: once when the backend stages a change, and again at apply time, when the config's guardrail limits are re-checked. The limits in the config should therefore be the same ones the backend stages under. When he changes the numbers, he keeps both places in agreement.